Moving an existing commerce agent onto the anthropics/commerce-agents reference does not have to happen in one change, since the rows of the conversion table (the row-by-row comparison of the agent with the reference) can land one at a time. What makes this possible, according to the commerce-builder plugin's `/review-commerce-agent` command, is a preparatory move made ahead of the first code row. The service calls that the agent already makes are turned into a `StorefrontBackend` or `MerchantBackend` subclass.